# Command glossary: Claude Code slash commands added or extended in 2.1.0 and 2.1.3

A slash command is an instruction typed into the Claude Code prompt with a leading `/`. The five below were introduced or gained abilities in early January 2026.

**`/config`** opens Claude Code's configuration. Version 2.1.3 (January 9, 2026) put a release channel toggle there, with the choices `stable` and `latest`.

**`/doctor`** reports problems with a setup. In 2.1.3 it started warning about unreachable permission rules, which are rules that cannot take effect. Each warning included where the rule came from and actionable guidance on fixing it. The warnings also appeared right after rules were saved, so `/doctor` was one of two places to see them.

**`/plan`** was added in 2.1.0 (January 7, 2026) as a shortcut that enabled plan mode straight from the prompt. Plan mode is for working out an approach before edits. The same release dropped the permission prompt on entry, so users could enter plan mode without approval.

**`/remote-env`** and **`/teleport`** were a pair from 2.1.0 that allowed remote sessions to be resumed and configured. They were added for claude.ai subscribers.

To match a need to a command: a permission rule that seems to do nothing calls for `/doctor`, a change of release channel calls for `/config`, planning calls for `/plan`, and remote session work under a claude.ai subscription calls for `/teleport` and `/remote-env`.